Which columns belong in the log table? The developer of a voice-memo summarizer wants one row per Claude reply and needs to know what comes back. A successful Claude Messages API response is a JSON object, and a naturally completed one looks like this:

```json
{
  "id": "msg_01234",
  "type": "message",
  "role": "assistant",
  "content": [
    {
      "type": "text",
      "text": "Here's the answer to your question..."
    }
  ],
  "stop_reason": "end_turn",
  "stop_sequence": null,
  "stop_details": null,
  "usage": {
    "input_tokens": 100,
    "output_tokens": 50
  }
}
```

The `content` field is an array of blocks, so the summary text sits inside a block of type `text` and not at the top level. Token counts are nested under `usage` as `input_tokens` and `output_tokens`. The `stop_reason` field says why Claude stopped generating, and `end_turn` marks a natural finish. In this example both `stop_sequence` and `stop_details` are `null`, so those two columns must accept empty values.